# How to sync compliance review cases with Python

The Claude API's beta List Review Cases endpoint (`GET /v1/compliance/review/cases`) returns the cases that Anthropic has sent about flagged messages. These steps keep a local copy current.

1. Keep a watermark, which is the largest `updated_at` value read so far.
2. Send it as `updated_at[gte]`. This date-time filter deliberately returns some cases slightly older than the given time, so that a sync misses no change.
3. Set `order_by=updated_at` and `order=asc`. Both differ from the defaults, which are `created_at` and `desc`. Ties are sorted by `id`.
4. Follow `next_page` through the `page` parameter until it is null. Repeat the same filters and sort order each time, because a cursor works only with those of the request that returned it.
5. Match results by `id`, and save the new watermark after the last page.

```python
import os
from datetime import datetime
import requests

URL = "https://api.anthropic.com/v1/compliance/review/cases"
HEADERS = {
    "anthropic-version": "2026-10-21",
    "Authorization": f"Bearer {os.environ['ANTHROPIC_API_KEY']}",
}

def parse(ts):
    return datetime.fromisoformat(ts.replace("Z", "+00:00"))

def sync(store, watermark):
    params = {
        "updated_at[gte]": watermark,
        "order_by": "updated_at",
        "order": "asc",
        "limit": 100,
    }
    newest = watermark
    while True:
        response = requests.get(URL, headers=HEADERS, params=params)
        response.raise_for_status()
        body = response.json()
        for case in body["data"]:
            store[case["id"]] = case
            newest = max(newest, case["updated_at"], key=parse)
        if body["next_page"] is None:
            return newest
        params["page"] = body["next_page"]
```

The loop ends on a null cursor, not on a small page, since a page can be short or empty while `next_page` is still set. `limit` accepts 1 to 100 and defaults to 20. Each run picks up new cases, newly closed cases and cases with a new notice.